**Recognizing `plugin_` and `pluginver_` IDs in Claude API output**

An `id` starting with `plugin_`, next to `latest_version_id` and `served_version_id` values starting with `pluginver_`, appears in this partial example:

```json
{
  "id": "plugin_01JyHfbRkZvD1gW7oTqXc3Ne",
  "display_name": "Code Review Helper",
  "latest_version_id": "pluginver_01KaZmQpRsTuVwXyZ2b4c6d8",
  "manifest_version": "1.2.0",
  "served_version_id": "pluginver_01K9wPcHd4Rm2Tx8Vq6Ln3Sb",
  "served_version_pinned": true,
  "type": "plugin"
}
```

The full example also carries `name`, `description`, `components` (such as a `skill`), `content_scan`, `created_by`, `marketplace_id`, `owner`, `reach` and `organization_installation_preference`. It is a Plugin object from the `data` array of List Plugins, `GET /v1/organizations/plugins`, which only Claude Enterprise organizations can call.